**Q: Our team runs everything through Kafka. Can an MCP server publish its events straight to a topic so we get high availability?**

SEP-3415, the Model Context Protocol (MCP) Events Extension (created 2026-10-05, status Final), defines no binding for Kafka or for any other message queue system, such as SQS, MQTT or Pub/Sub.

For high-availability delivery through a queue, deploy an MCP proxy. The proxy receives events through one of the extension's three delivery modes (poll, push or webhook) and writes them to your organization's queue infrastructure. Your client then reads from the queue with the queue's native client, which for you is a Kafka client. This arrangement keeps the protocol transport-agnostic while allowing any intermediary.